The nightly job that Lukas wrote treats any HTTP 200 from a plugin upload as all clear and throws the response body away. A teammate asks whether that could hide a problem with the uploaded files.

It could. With Create Plugin Version, an endpoint of the Plugins API for Claude Enterprise organizations, a successful upload can come back with a content scan warning. An example 200 response contains:

```json
"content_scan": {
  "assessment": "warn",
  "reason": "credential_exposure",
  "status": "completed"
}
```

The status code tells Lukas that the version was stored, while `content_scan` in the returned PluginVersion object carries the scan of that version. His job should parse the body and flag an `assessment` of `warn` along with its `reason`. A null `content_scan` means the version has not been scanned. A new version is served to members unless the Plugin's served version has been pinned.